Several limits can be configured in one Claude Enterprise organization at once: an organization-wide default, limits for seat tiers, limits for groups where group-based limits are in use, and overrides for individuals. Each member's spend is still governed by a single resolved result. A member who has an individual override gets that override, whatever the other levels say. Everyone else falls back to a group, seat tier or organization setting. In the Spend Limits API, the result of this resolution is called the member's effective spend limit.